Opening each pod's log by hand has become tedious for an engineer at a wind-farm operator, whose turbine-maintenance server on Kubernetes serves Claude Enterprise through an MCP tunnel that now goes out through an HTTP forward proxy. Two commands cover a Helm install. The first lists the gateway pods, and the second filters their `tunnel-client` container logs:

```bash
kubectl -n mcp-tunnel get pods -l app.kubernetes.io/component=gateway
kubectl -n mcp-tunnel logs -l app.kubernetes.io/component=gateway -c tunnel-client --prefix --tail=-1 |
  grep -E "relay authenticated|at capacity"
```

An install with another install name uses that name in place of `mcp-tunnel`. The text `relay authenticated` shows that Anthropic accepted the tunnel's connect token. Expect `2/2` under `READY` for each pod, `relay authenticated` lines that list your route names, and no `at capacity` line. These commands also pass for a client that connects directly, so the tunnel client's `doctor` check remains the test of whether the proxy is used.